Halfway through wiring Microsoft sign-in into a TypeScript script that drafts newsletters with Claude on Azure, a marketing technologist gets stuck. The function that builds the token provider takes a second value, a web-address-like string, and she doesn't know which one to supply.

That string is the token scope. For Azure AD (Microsoft Entra) authentication with the Anthropic SDK for Microsoft Foundry (`@anthropic-ai/foundry-sdk`), which reaches the Claude API via Microsoft Azure AI Foundry, the scope is `https://ai.azure.com/.default`. It goes second in `getBearerTokenProvider(credential, scope)`, after the credential.

```ts
import { getBearerTokenProvider, DefaultAzureCredential } from '@azure/identity';

const credential = new DefaultAzureCredential();
const scope = 'https://ai.azure.com/.default';
const azureADTokenProvider = getBearerTokenProvider(credential, scope);
```

The resulting `azureADTokenProvider` is what she gives to the `AnthropicFoundry` constructor instead of an API key.